**Safe logging in a STDIO TypeScript MCP server**

*Q: STDIO MCP server, TypeScript. How do I log?*

Send your logs to stderr or to files. The simplest option for a STDIO-based Model Context Protocol (MCP) server in TypeScript is `console.error()`, which writes to stderr and is safe:

```javascript
console.error("Server started"); // stderr is safe
```

A plain status message such as "Server started" can go through `console.error()` even though it isn't an error. If you prefer a logging library, choose one that writes to stderr or to files. What you must avoid is standard output (stdout): anything written there, including `console.log()` output, corrupts the JSON-RPC messages and breaks a STDIO server.